Caller identity is what a refusal's credit token is bound to on Claude Models on Google Cloud (Google managed) and on Amazon Bedrock, bedrock-runtime included, since neither has workspaces. The token belongs to fallback credit, which spares a refused Claude request's retry on another model from a second caching payment. Besides those platforms, the feature runs on Microsoft Foundry, Claude Platform on AWS, Claude Models on Google Cloud (Anthropic managed) and the Claude API, and its status on all of them is beta.